# Reading a programmatic tool calling response in the Claude API

Programmatic tool calling (PTC) lets Claude write code that invokes a developer's tools from inside the code execution environment, instead of making a round trip through the model for every call. The Claude Cookbook tutorial published November 24, 2025 runs it in Python on the beta messages API, with `"advanced-tool-use-2025-11-20"` in `betas` and `"code_execution_20250825"` in each tool's `allowed_callers`.

In that example, run on `claude-sonnet-4-6`, the first response stopped with `stop_reason` `tool_use` and held three content blocks:

1. A text block in which Claude said what it was about to do.
2. A server tool use block containing the Python that Claude wrote. Its ID began with `srvtoolu_` and its caller was `direct`.
3. A tool use block for `get_team_members`, with an ID beginning `toolu_`, whose caller was the code execution environment.

The `caller` field is what tells the two kinds of invocation apart. `block.caller["type"]` equals `"direct"` when the model called the tool itself and `"code_execution_20250825"` when the call came from running code.

Although the third block originated in Claude's code, the function still runs in the developer's application. The agent loop walks through `response.content`, picks out each `BetaToolUseBlock`, reads `block.name`, `block.input` and `block.id`, and calls the matching local function from a name-to-function mapping with `tool_functions[tool_name](**tool_input)`.

The answer travels back through the Claude API in one shape for both caller types:

```python
{"type": "tool_result", "tool_use_id": tool_use_id, "content": content}
```

The audience differs, however. The model sees results of direct calls only. A result for a `code_execution_20250825` call reaches the code execution container and nothing else.